**Reading a property missing from an Anthropic Go SDK response struct**

*Claude API response has a key. Go struct has no field for it. How do I read it?*

Look it up in `ExtraFields` and call `Raw()` on the entry. In the Anthropic Go SDK, a response struct such as the `message` returned by `client.Messages.New()` has a `JSON` member, and `JSON.ExtraFields` is where you find properties that the struct doesn't define. Its type is `map[string]respjson.Field`, so you index it by the property's name and get a `respjson.Field` back. `Raw()` then gives you that property's raw JSON as a string.

```go
raw := message.JSON.ExtraFields["my_field"].Raw()
fmt.Println(raw)
```

Replace `my_field` with the name of the key you saw in the response.